If skill descriptions are being cut short in Claude Code, three tools show what is happening to the skill listing (the skill names and descriptions Claude receives in context). To confirm that the listing went over its budget, look for the warning in the debug log by running with `--debug`. To estimate how much context the listing costs and which entries weigh most, run `/doctor`. To decide which skills to switch off, run `/skill-doctor`, available from v2.1.252 except in sessions that skip feature-flag fetching.